Not every call in the history still waits on a client that reconnects to a Claude Managed Agents session with async tools, a beta feature. A result recorded on the calling thread removes a call from the pending list. For built-in and MCP calls, a confirmation on the calling thread is also enough. Calls from a thread that can't take any more input are removed too, and the status that identifies such a thread is `terminated`.